A settings file's `env` block cannot switch off the prompt that Claude Code shows in `bypassPermissions` mode before `rm` or `rmdir` removes a critical path, such as your working directory. The switch has to be present in the environment that launches Claude Code, for example the shell where you type `claude`. That launch environment is the only place Claude Code looks for `CLAUDE_CODE_EVEN_MORE_DANGEROUSLY_SKIP_PERMISSIONS=1`, which needs v2.1.311 or later. Because the variable removes a safety prompt for destructive deletes, it belongs only in an isolated environment you can afford to lose.